A maintenance clerk inherits records typed by several people. One closed repair is dated 12/4/2026, and another has a date nobody can make out. She asks how the morning safety list treats them.

The lockout list of the morning-plant-pulse skill, in Anthropic's Claude for Manufacturing plugin, names machines to lock out and has a rule for each case. A date like 12/4/2026 counts as the later of 4 December and 12 April that is no later than tomorrow. On a run in September 2026 it therefore reads as 12 April, and on a run in mid-December 2026 as 4 December.

A closed record whose date cannot be read lists the machine when it is down, or when its output has stopped while other machines run. Otherwise the machine is named in `cannot_tell`, a field of the `lockout` key in `pulse_model.json`.